**`BetaMCPToolResultContent` (Claude Platform, beta Messages API)**

`BetaMCPToolResultContent` is a union type in the beta Messages API with two members. One is `BetaTextBlock`. The other is `BetaMCPToolResultImageBlock`, which represents an image that an MCP tool returned. When an image is left out, a `text` block takes its place.

```
BetaMCPToolResultContent = BetaTextBlock or BetaMCPToolResultImageBlock
```